Code that reads a single-model lookup from the Claude API can take its field names from the example response of the beta Get a Model endpoint (`GET /v1/models/{model_id}`). Naming fields there are `id`, `display_name` and `line`. Timestamps appear as `created_at`, `deprecated_at` and `retires_at`, alongside `lifecycle`. Token fields are `max_input_tokens` and `max_tokens`. The rest are `allowed_fallback_models`, `capabilities` and `type`, whose value is `"model"`. The object holding these fields is called `BetaModelInfo`.